**A user says their upload was refused last week. Can I find the filename or fetch the file from the Inference hooks file check records?**

Neither is there. File checks, the beta part of Inference hooks for Claude Enterprise that covers some uploads on claude.ai, keep no copy of the file after the verdict. They also discard the file frame, the payload with metadata and sensitivity labels that was sent to your AI security server for the allow or deny decision.

The check's own records contain no file name, no label and no content. And because the check happens before storage, an upload that it refuses isn't stored.